Around four in the morning, a bakery's back-office PC drops to its lock screen, just as Claude Opus 5.5 is totting up wholesale orders in a desktop program. The developer's fallback is to send a plain black picture whenever the screen can't be grabbed.

A black picture doesn't say what happened. With the computer use toolset (`computer_toolset_20260801`) on the Claude API, a failed `screenshot` call is reported as an error, in a user message like this:

```json
{
  "role": "user",
  "content": [
    {
      "type": "tool_result",
      "tool_use_id": "<id>",
      "toolset_name": "computer",
      "content": "Error: Failed to capture screenshot. Display may be locked or unavailable.",
      "is_error": true
    }
  ]
}
```

The `<id>` placeholder takes the ID of Claude's `screenshot` call. The message suits a locked display and an unavailable one alike. When the call was one of several in a turn, the later ones go unexecuted but each still receives a result.